A newly hired engineering lead at a telecom provider has to plan testing for an assistant that helps customers change mobile plans. She wants a checklist of categories so that nothing large is left uncovered.

Anthropic's guide to the anatomy of effective commerce agents, published September 2, 2026, lists five types of eval cases, an eval being a test of the agent's behavior run before deployment:

1. Core requests, which make up the bulk of traffic.
2. Context-dependent requests, such as references to what is on screen or constraints from earlier turns, along with memory.
3. Safety and brand cases, where a failure costs money or trust.
4. Interface evaluations, which check what is rendered to the user.
5. Requests that belong to multiple capabilities at once, such as pricing and inventory together.

The guide also asks for a negative counterpart to every positive case.